**A dataset mentioned in the job but never mounted**

A Claude Managed Agents job says "summarize the sales dataset," yet no such file was mounted for the session. That is one of the gaps to catch before a run, since each referenced file, repo or dataset must be mounted. Two related questions belong to the same review. Does the networking choice let the agent reach every external host? Can anyone check that the work is done? This pre-run review is the viability gate.